# Decision guide: which Archive Environment request fits your platform

The Claude API's beta Archive Environment operation archives an environment by ID. Its URL and credentials depend on where you reach Claude.

| Platform | Credential | Where the workspace ID goes |
|---|---|---|
| `api.anthropic.com` | Anthropic API key as a Bearer token | not sent in the reference call |
| Claude Platform on AWS | AWS SigV4 request signing | `anthropic-workspace-id` header |
| Google Cloud (Anthropic managed) | gcloud application-default access token | URL path, along with the project |

**If you hold an Anthropic API key,** post to `https://api.anthropic.com/v1/environments/$ENVIRONMENT_ID/archive` with `Authorization: Bearer $ANTHROPIC_API_KEY`.

**If you use Claude Platform on AWS,** have curl sign the request with your AWS credentials:

```bash
curl https://aws-external-anthropic.$AWS_REGION.api.aws/v1/environments/$ENVIRONMENT_ID/archive \
    -X POST \
    -H 'anthropic-version: 2026-10-21' \
    -H 'anthropic-beta: managed-agents-2026-04-01' \
    --aws-sigv4 "aws:amz:$AWS_REGION:aws-external-anthropic" \
    --user "$AWS_ACCESS_KEY_ID:$AWS_SECRET_ACCESS_KEY" \
    -H "x-amz-security-token: $AWS_SESSION_TOKEN" \
    -H "anthropic-workspace-id: $ANTHROPIC_AWS_WORKSPACE_ID"
```

**If you use Google Cloud (Anthropic managed),** obtain a token from gcloud and place the project and workspace in the path:

```bash
curl https://claude.googleapis.com/v1/projects/$ANTHROPIC_GOOGLE_CLOUD_PROJECT/locations/global/workspaces/$ANTHROPIC_GOOGLE_CLOUD_WORKSPACE_ID/invoke/v1/environments/$ENVIRONMENT_ID/archive \
    -X POST \
    -H 'Content-Length: 0' \
    -H 'anthropic-version: 2026-10-21' \
    -H 'anthropic-beta: managed-agents-2026-04-01' \
    -H "Authorization: Bearer $(gcloud auth application-default print-access-token)"
```

The endpoint defines three headers, all optional: `anthropic-version` (a string), `anthropic-beta` (an array of AnthropicBeta values) and `anthropic-workspace-id` (a string). Of the three platform calls, only the AWS one sends the workspace header, while all three send the version and beta headers. Both the direct API and Google Cloud use a Bearer token, but they obtain it from different places.